Short, practical training suits humanitarian field teams better than long sessions when they start using Claude in a new context. Remote districts call for a low-bandwidth option, technical systems call for version-aware accuracy, and persistent context spares staff from rebuilding background each session. These needs were identified by Prosper Global as it brought field teams on board, and described to Anthropic by Nayid Orozco, who manages its Claude deployment.